**Tried to plan a `flagged_messages:read` rule into our provisioning script. Can automation create it like our other federation rules?**

No. A Workload Identity Federation rule with this `oauth_scope` must be created by an organization admin in the Claude Console. The scope grants access to the Safety Cases API endpoint that reads a flagged message from any workspace in the organization, and the rule has these requirements:

- Its service account needs the `admin` organization role.
- An organization admin must create it in the Claude Console.
- Only an organization admin can edit it or change its issuer's signing keys.

Leave this rule out of the script and ask an organization admin to set it up. Later edits and signing key changes go through an admin as well.